**What `scope` reveals that `workspace_id` hid**

`scope` replaces `workspace_id` on API keys returned by the Claude Admin API in version `2026-10-21`. For a key scoped to any workspace, the default one included, `scope.workspace_id` gives that workspace's real ID. A key scoped to the organization has no `workspace_id` and looks like this:

```json
{"type": "organization"}
```

Version `2023-06-01` reported `workspace_id` as `null` for both default-workspace and organization keys, so the two were indistinguishable by that field.